**Delivery check for an MCP server in a self-hosted session**

The delivery check asks whether an MCP server reached a Claude Code self-hosted session at all. Run it when the server's tools are missing on later turns as well as the first, since a server that only missed a connection wait gains its tools later on its own. One way is to start a session on the environment and ask Claude to list its MCP tools. The runner, the process that executes sessions on your infrastructure, also logs a startup warning when it drops an entry with an unrecognized `type`. Self-hosted environments are in public beta on Team and Enterprise plans.